Claude Code's suggested first task for a new user is a bug the developer has been putting off because it's tedious. A flaky test is a typical example, and the request can be a single sentence with the real file name filled in for the bracketed placeholder:

```
the test in [file] is flaky — figure out why.
```

This is the reply the Claude Code communications kit gives to "What should I try first?"